**`forceLoginMethod` and `forceLoginOrgUUID` in Claude Code**

These two keys, set in an organization's managed settings (the administrator-deployed `managed-settings.json` or the same JSON delivered another way), pin how and where people log in. `forceLoginMethod` fixes the login method, and `forceLoginOrgUUID` fixes the organization. With the values below, Claude Code allows only claude.ai logins, and only in the listed organization. The placeholder UUID must be replaced with the organization's own.

```json
{
  "forceLoginMethod": "claudeai",
  "forceLoginOrgUUID": ["xxxxxxxx-xxxx-xxxx-xxxx-xxxxxxxxxxxx"]
}
```